A museum's visitor app already uses the Claude API to answer questions about exhibits. The developer now wants a "find similar artworks" button that matches catalog descriptions by meaning, and assumes the same Anthropic account can turn each description into a list of numbers for comparison.

Those numeric representations are text embeddings, and Anthropic has no embedding model of its own. On Claude Platform, that step goes to an outside provider. Voyage AI by MongoDB is one option, offering general-purpose, multimodal, contextualized, and domain-specific embedding models plus rerankers. It needs a separate model API key created in MongoDB Atlas, and the `voyageai` Python package must be version 0.3.7 or later to use such a key:

```python
import voyageai

vo = voyageai.Client()  # reads VOYAGE_API_KEY
result = vo.embed(["Bronze horse, cast in two parts"], model="voyage-4", input_type="document")
```

Other vendors deserve a comparison before the museum commits.